**Does "Diligence" in the AI Fluency Framework just mean double-checking the AI's answers for mistakes?**

Evaluating answers belongs to a different competency, Discernment, which covers judging AI outputs and behaviors. Diligence is about ensuring responsible AI collaboration. The Claude Academy course "AI Fluency: Framework and Foundations" attaches three ideas to it: accountability, transparency, and responsibility in the work you do with AI.

Put side by side, Discernment concerns the critical evaluation of what the AI produces, while Diligence concerns how responsibly you carry out the collaboration. Both are among the framework's four core competencies, the 4Ds, which also include Delegation and Description.